Claude Code's managed settings are the mechanism that an organization uses to control SSH sessions in Claude Desktop. An SSH session runs Claude Code on a remote machine, so two machines are involved, and each takes different settings. Managed settings deployed on users' computers limit where sessions run. Enforcing hooks is handled on the other side of the connection: for that, the admin deploys managed settings on the remote machine.